**One PATCH-style helper, and the spending cap never moved**

To keep code short, a Go developer at a crossword publisher wrote a single helper that always submits every session field together. An editor raises the spending cap during a large clue review, and neither the cap nor anything else changes.

The review is a workflow run in Claude Managed Agents (beta): many agents driven by a program that the session's agent wrote. While any run is open, even a paused one, updating the session's `agent` (`Agent` in Go and C#) returns 400 with `"workflow_run_open"`. The server rejects the request whole, so `budget` (`Budget` in Go and C#) is lost along with it.

The helper should leave `Agent` out of the request that carries `Budget`. It can send the `Agent` change once every run has its `workflow_run.status_ended` event, whether the runs finished or the agent was asked to stop them.